**How should a Python UI route the different parts of a Claude stream?**

*My interface has separate panels, and I want each part of Claude's output in the correct one. What kinds of content can show up, and how do I tell them apart mid-stream?*

Claude may return three kinds of content: text, thinking blocks and tool use. To treat them separately with the Anthropic Python SDK, iterate over the stream itself with `for event in stream:` inside a `client.messages.stream(...)` block, then branch on `event.type`.

```python
with client.messages.stream(
    model="claude-opus-5-6",
    max_tokens=64000,
    messages=[{"role": "user", "content": "Compare these two plans"}]
) as stream:
    for event in stream:
        if event.type == "content_block_start":
            print("\nnew block:", event.content_block.type)
        elif event.type == "content_block_delta":
            print("piece:", event.delta.type)
```

A `"content_block_start"` event announces a new block and its kind. A `"content_block_delta"` event carries an incremental piece of a block's content.